The owner of an online pottery shop written in PHP wants product descriptions generated from short notes. Everything else is billed through AWS, and she has been sketching her own request-signing code. That work is unnecessary: the Anthropic PHP SDK includes `Anthropic\Bedrock\MantleClient`, the client for Claude in Amazon Bedrock's `bedrock-mantle` endpoint, which serves the Messages API and can be called with AWS SigV4 signatures.

Install it with `composer require anthropic-ai/sdk aws/aws-sdk-php`. The region goes into the constructor as the named argument `awsRegion`, and the token limit is spelled `maxTokens`. This call sends a greeting to Claude Opus 5.5 and prints the first text block:

```php
use Anthropic\Bedrock\MantleClient;

$client = new MantleClient(awsRegion: 'us-east-1');

$message = $client->messages->create(
    model: 'anthropic.claude-opus-5-5',
    maxTokens: 1024,
    messages: [
        ['role' => 'user', 'content' => 'Hello, Claude'],
    ],
);

echo array_find($message->content, fn ($block) => $block->type === 'text')->text;
```